Two terminals were open on Hana's laptop, both running Claude Code in the same isolated copy of her analytics repository. She finished in one, exited, and chose to remove the copy. The folder was still there afterward, and she suspected the removal had failed.

The behavior is intended. The copy is a git worktree, a separate working directory with its own branch, which Claude created with git. When you exit an interactive session and Claude Code finds another session in that worktree, the worktree and its branch stay, even if you selected removal. Claude Code prints a message containing `Worktree kept at`, and that message is what Hana should follow next. Her second terminal's session still has its directory and branch to work in.